**Fallback after a `refusal`: two locations for the retry**

Fallback on the Claude API is the retry of a refused request on another model, called the fallback model. A refusal shows up in a successful Messages API response as the `stop_reason` value `refusal`, meaning Claude declined to respond, and `stop_details` is the field to read. The retry itself can happen server-side or inside the developer's own client. Requests that enable Resumable Messages (beta) handle `refusal` through that feature's steps instead.